Two kinds of information feed a case analysis memo scaffold in Claude for Law School Clinics, Anthropic's legal-clinic plugin. The facts are read from the intake summary and case notes. The clinic's settings, namely its practice areas, jurisdiction and supervision style, are read from `~/.claude/plugins/config/claude-for-legal/legal-clinic/CLAUDE.md`. Loading both is what the plugin's `memo` skill, in the anthropics/claude-for-legal repository, instructs Claude to do.